**Q: I'm new to Zoom's APIs. If I use their official OpenAPI files, which parts of Zoom will I actually be able to call?**

Only a small part. The Zoom plugin's OpenAPI reference, in the rest-api skill of the partner-built Zoom plugin in anthropics/knowledge-work-plugins, says that Zoom has 600+ endpoints and that the official OpenAPI specs cover a small subset of them. Eight areas are covered:

- Meetings
- Users
- Accounts
- Groups
- Reports
- Webinars
- H.323 Devices
- IM Groups

An endpoint is one callable operation or URL of the API. If your integration needs something outside those eight areas, the official specs won't describe it, and a client generated from them won't include it.